**Q: I have a hunch that I mostly talk to Claude late at night. Is there anywhere that shows when and how much I use it?**

Look at "Your time with Claude" in your monthly recap, Claude's overview of your usage patterns. It leads with three headline stats: your most active day, your peak hour, and your total conversations. The peak hour is the one that will test your hunch. Below those stats, a daily activity chart shows how your conversations were spread across the period the recap covers. The monthly recap is available on Free, Pro, Max, and Ultra plans on the web, Claude Desktop, and Claude for iOS and Android. It appears only when memory is on, and Team and Enterprise plans don't have it.